Screenshots from a museum exhibit research agent show a sponsor's website that was never on the approved list. The function that approves addresses didn't fire once for that site, and it appears to have no bug.

That matches how the browser toolset (beta, Python and TypeScript SDKs) works. The SDK calls the URL policy, passed as `url_policy` or `urlPolicy`, only when `navigate` is given a URL. It doesn't call the policy when `navigate` receives `"back"`, `"forward"`, or `"reload"`. Links that Claude clicks, forms that it submits, redirects, and requests that a page makes on its own also never pass through the policy. Only the driver, the code that operates the browser, sees those.

To close the gap, the developer intercepts requests in the driver and checks each with the function that the policy uses, then adds egress rules on the container for what interception can't see.